The stakeholder-summary skill in the commercial-legal plugin of Anthropic's claude-for-legal repository tells Claude what to do when a contract summary's destination looks outside the privilege circle. Claude flags the issue and offers three choices: (a) the privileged version for legal only, (b) a sanitized version for the broader channel, or (c) both. The skill warns against silently applying a privileged header and then helping paste the text somewhere that header won't protect it.